Token scope in Resumable Messages (beta, Claude Platform) defines who may send a resumption token, the value that continues a stopped turn. The standard rule restricts use to the organization and workspace that received the token. Amazon Bedrock, on both `bedrock-mantle` and `bedrock-runtime`, substitutes the AWS account for that pair. A token of the `available_on_other_model` kind carries one more restriction, since it is bound to the platform as well.